A university lab manager knows that about 300 researchers belong to the department's Anthropic organization, yet his headcount script reports 20 every time it runs.

The script calls the Claude API's beta List Users endpoint, `GET /v1/organizations/users`, without setting a page size. The `limit` query parameter controls how many users come back per page. It defaults to 20 and accepts values from 1 to 1000. Raising it lets all 300 researchers fit in one response:

```bash
curl "https://api.anthropic.com/v1/organizations/users?limit=1000" \
    -H 'anthropic-version: 2026-10-21' \
    -H "Authorization: Bearer $ANTHROPIC_API_KEY"
```

Because 1000 is the maximum, an organization with more members than that still needs several requests. The response's `has_more` boolean tells the script whether further results exist in the direction it is paging.